**Brainlabs' Claude Cowork rollout**

Brainlabs, a media agency, deployed Claude Cowork to about 1,000 employees over four weeks, according to Anthropic's customer case study. Cowork let staff hand recurring tasks to Claude inside the tools they already used. During those four weeks, employees authored roughly 400 skills, which are custom extensions of Claude's capabilities. The case study reports a 91% adoption rate in North America. The original target had been shorter: Claude live across the entire workforce in one week.